Staff at a logistics company have started letting Claude pull from their own email and calendars in Slack channels. Some results pause for the requester's approval before they post. Hana, the IT administrator, wants to find where that holding behavior is managed.

The feature is personal connectors in Claude Tag, meaning tools a user adds to their own claude.ai account and that Claude can use for that user's requests in Slack. On Team and Enterprise plans, an admin manages what Claude holds for review from these connectors.

Hana opens `claude.ai/admin-settings/claude-tag`, goes to **Claude's access**, and selects the **Personal connectors** tab. Any Claude Tag connectors that an admin attached to a channel are a separate kind of access, and the channel keeps working with them.